**How to set up Claude Cowork to build a clickable HTML prototype**

These steps prepare Claude Cowork to turn a written flow into a prototype made from your own design system.

1. **Open the connector settings.** Go to Customize → Connectors in Cowork. Connectors let Cowork work directly with your systems, and you control permissions and access.

2. **Connect Figma.** Cowork reads the published components and variables, so the prototype uses the real library.

3. **Connect GitHub.** Cowork pulls the design-system package, so the markup it generates matches what engineering ships.

4. **Decide on Google Drive.** This connector is optional for the workflow. With it, Cowork reads the flow description and writes the prototype link back to the project doc.

5. **Assemble a working folder.** Drag the flow description or spec, the component library export, your tokens and sample content into one folder on your machine. For an invite flow, it might hold:

```
Prototypes / Invite-Flow
  invite-flow-spec.docx
  tokens.json
  design-system.css
```

6. **Point Cowork at the folder.** Cowork reads from it and writes the prototype HTML back into a subfolder.

7. **Send the prompt.**

```
Build a clickable HTML prototype of the flow in this folder using only components from our design system library. Wire up the navigation, use realistic placeholder data, and write it to prototype/index.html so I can click through in a browser.
```

When Cowork finishes, open `prototype/index.html` in a browser and click through the flow.